**Code execution container time on Claude Platform**

Container time is the time the code execution sandbox on Claude Platform is in use, and it is billed hourly beyond a free allowance. This charge matters when a large file is moved out of the prompt, mounted through the Files API and processed in the sandbox. The move reduces input tokens because only the answer enters Claude's context, but the hourly container cost has to be weighed against that reduction once the free allowance is used up.